**Q: My app decodes a JWT from an env var at startup, so an ordinary placeholder string would break it. Can Claude Code's sandbox mask the token in a way that still looks like a token?**

Yes. Add `"decode": "jwt"` to the `mask` entry in `sandbox.credentials.envVars`. Claude Code verifies that the variable's whole value is a JSON Web Token (JWT), then hands sandboxed commands a fake token that is structurally valid, so code can still decode it.

```json
{ "name": "SERVICE_JWT", "mode": "mask", "decode": "jwt" }
```

Watch the failure case: a value that doesn't verify as a JWT passes through unmasked, with a warning. You can't tighten that with `onExtractNoMatch`, which accepts only `"warn"` on a `decode` entry. Also, `decode` can't share an environment variable entry with `extract`.